**Triggering compaction in a long tool loop**

Omar built a research assistant in PHP that calls tools for dozens of turns. When the conversation grows long, his own code stops the loop, trims old messages and starts again, which is fragile.

The tool runner in the Anthropic PHP SDK, the helper that drives a tool-calling loop, has a method for this moment. Version 0.51.0 (2026-09-22) added `compactBeforeNextTurn()` to the tool runner, so after upgrading Omar can call it to ask for compaction before the next turn in place of his restart logic.

The same release brought other additions he can use in tool-heavy code:

- inline tool definitions and MCP (Model Context Protocol) tool-list pinning, listed as beta
- static `with()` constructors on discriminated unions, the types that take one of several variants

All of these need version 0.51.0 or later.